# Getting from signaling to media in Zoom RTMS

To become ready for media, a client needs two successful handshakes, each shown by `status_code` 0. The first success, in the signaling response (`msg_type` 2), supplies the media server URL, where the client opens the media WebSocket and sends `msg_type` 3, DATA_HAND_SHAKE_REQ. The second success arrives as `msg_type` 4, DATA_HAND_SHAKE_RESP. The Zoom plugin's SDK-free RTMS example in anthropics/knowledge-work-plugins then returns to the signaling socket, not the media socket, and sends `rtms_stream_id` in `msg_type` 7, CLIENT_READY_ACK. It reads the media URL like this:

```javascript
const mediaUrl = msg.media_server.server_urls.all;
connectToMedia(idValue, streamId, mediaUrl);
```